**Pre-release checklist for apps that store Sign in with Claude refresh tokens**

Work through these items before shipping. Sign in with Claude is a Beta Service, so its endpoints, parameters and behavior can change, and it might not be suitable for production use. Two terms appear below. Offline access is the user's approval that lets your app keep its access. A sign-in connection is the record of the lasting link that such a sign-in creates.

- [ ] **Nothing waits for a disconnect notice.** Anthropic does not tell your app that a connection has ended, however it ended. Remove any logic that depends on such a notice.
- [ ] **The refresh code has a branch for `invalid_grant`.** With no notification available, an app that holds refresh tokens needs this branch, and it should mark the user as signed out.
- [ ] **Expiry follows that branch too.** An expired refresh token is rejected with `invalid_grant`, exactly as it would be after the user unlinked your app or clicked **Log out of all devices** on claude.ai.
- [ ] **The recovery sign-in asks for offline access.** A sign-in without it makes no connection.
- [ ] **Per-device storage has been considered.** The recovery sign-in ends the user's tokens on other devices. If each device keeps its own tokens, confirm that the user is the one who starts it.
- [ ] **Help content names the unlink location correctly.** Users end the link on claude.ai in **Settings > Account**, under **External apps you signed in to with Claude**.
- [ ] **Help content says that an unlink is permanent.** It can't be undone. Linking again takes a new sign-in with offline access approved, which makes a new connection.